# Lab exercise: send a first test span from the Claude API

In this lab you create an OpenTelemetry *destination*, the Claude Console setting that tells the Claude API your observability platform's OTLP endpoint and how to authenticate with it. The lab assumes that you hold the admin role and that your platform isn't among the listed providers. Once a destination exists, Anthropic sends traces of your organization's Claude Platform activity to that third-party endpoint, in accordance with your provider terms and access controls. The provider then holds the delivered data, outside Anthropic.

**Part A: build it**

1. Go to https://platform.claude.com/settings/opentelemetry and click **Add destination**.
2. Set **Provider** to **Custom**. You then supply the **OTLP endpoint URL** and **Request headers** yourself, plus a **Traces endpoint URL** if you need one. A listed provider would ask for its own details, such as an API key, in place of those three fields.
3. Type a **Name** if you want one, for example "Acme's observability platform." The field is optional.
4. Under **Request headers**, add your platform's API key header. The Claude API sends these headers with each request. Secrets belong only in header values, and the Console won't display the values after you save.
5. For **Workspaces**, pick **All**, **Selected**, or **All except** to decide whose spans the destination receives.
6. Complete the remaining fields and click **Add destination** a second time to save.

**Part B: verify it**

Saving opens the destination's page. Click **Send test** there and read the message, which reports either that the destination received the test span or how the delivery failed. Finish by searching your observability platform for a span named `anthropic.test`.